**Getting task commands onto a policy-set proxy in Windows**

An organization sets its proxy by a policy that covers the entire Windows PC, yet commands such as `npm` and `pip` in a Claude Desktop on 3P task do not use it. The cause is that the sandboxed shell, the isolated environment that runs those commands, looks only at the proxy settings of the Windows user. The remedy is pinning the proxy through managed configuration, available from Claude Desktop 1.44121.1.